When text travels to or from an LLM under the Model Context Protocol (MCP), version 2026-07-28, it is wrapped in an object that carries the words in a string field called `text` and marks itself with `type: "text"`. Neither field can be left out. The sender may add `annotations` (typed `Annotations`, which a client can use to decide how the object is used or displayed) and `_meta` (typed `MetaObject`), but both are optional. The schema names this object `TextContent`.

```json
{ "type": "text", "text": "Tool result text" }
```